**I've just been told I'm responsible for getting Claude Code out to our whole engineering department. Is there one place that covers all of it, or do I have to piece it together myself?**

Start with the Claude Academy page called "Set up and govern Claude Code." It addresses deploying Claude Code across an organization end to end, in three areas: setup, governance, and rollout. Under its rollout planning heading you will find a deployment wizard, the enterprise admin guide, an overview of Enterprise billing, and a communications toolkit with message templates. A reference list follows, with guides on topics such as authentication, enterprise network configuration, the security model, server-managed settings, and team usage analytics.